Dele, a data analyst, installed a teammate's add-on yesterday so that failed pipeline runs would show up in his Claude Code session. Today he opens a new session and nothing arrives. The add-on is a channel packaged as a plugin: an MCP server that pushes outside events into a session. Using one takes two separate steps, and he did only the first.

Installing is done with `/plugin install`. Enabling happens per session, with a flag that names the plugin and the marketplace it came from:

```bash
claude --channels plugin:<name>@<marketplace>
```

If the plugin comes from his team's own marketplace and isn't on the approved allowlist, it also needs `--dangerously-load-development-channels` to run. Channels are in research preview, and on Team and Enterprise plans the organization must have explicitly enabled them.